100 per user per day is the figure to plan around when an automation creates or updates Zoom meetings through the Zoom REST API, as listed by the partner-built Zoom plugin for Claude in its meeting-automation guide (anthropics/knowledge-work-plugins). The number is a daily allowance tied to each user, not a per-second rate. In the guide's table under "Rate Limit Considerations", it appears as the limit for the operation "Create/Update meetings".